# Tracing one Claude API call from an Azure VM Scale Set

A Python batch worker on a VM Scale Set calls `claude-opus-5-6` using Workload Identity Federation.

**Stage 1: the Entra token.** The worker asks the Azure Instance Metadata Service (IMDS), the local token endpoint on VMs and VM Scale Sets, for a Microsoft Entra ID token for its managed identity. `<APP_ID>` is the client ID of the app registration standing for the Claude API audience.

```python
import os

import anthropic
import requests
from anthropic import WorkloadIdentityCredentials


def fetch_entra_token() -> str:
    response = requests.get(
        "http://169.254.169.254/metadata/identity/oauth2/token",
        headers={"Metadata": "true"},
        params={"api-version": "2018-02-01", "resource": "api://<APP_ID>"},
        timeout=5,
    )
    response.raise_for_status()
    return response.json()["access_token"]


client = anthropic.Anthropic(
    credentials=WorkloadIdentityCredentials(
        identity_token_provider=fetch_entra_token,
        federation_rule_id=os.environ["ANTHROPIC_FEDERATION_RULE_ID"],
        organization_id=os.environ["ANTHROPIC_ORGANIZATION_ID"],
        service_account_id=os.environ["ANTHROPIC_SERVICE_ACCOUNT_ID"],
        workspace_id=os.environ.get("ANTHROPIC_WORKSPACE_ID"),
    ),
)
```

Had the scale set held multiple user-assigned identities, the request would also carry `client_id=<IDENTITY_CLIENT_ID>`.

**Stage 2: the exchange.** The SDK presents the token at `POST /v1/oauth/token`, where it must satisfy the federation rule:

```json
{
  "name": "azure-inference-worker",
  "issuer_id": "fdis_...",
  "match": {
    "audience": "<APP_ID>",
    "claims": { "oid": "<object ID>", "tid": "<TENANT_ID>" }
  },
  "target": { "type": "service_account", "service_account_id": "svac_..." },
  "workspace_id": "wrkspc_...",
  "oauth_scope": "workspace:developer",
  "token_lifetime_seconds": 600
}
```

**Stage 3: the call.** The returned access token authenticates the request:

```python
message = client.messages.create(
    model="claude-opus-5-6",
    max_tokens=1024,
    messages=[{"role": "user", "content": "Summarize batch 42"}],
)
```

**Stage 4: renewal.** The rule's `token_lifetime_seconds` of `600` applies to the Anthropic access token and says nothing about the Entra token's lifetime. The SDK refreshes the access token without application code, calling `fetch_entra_token` again on each refresh.